**I'm fairly new to modeling. Even if the math ties, how does the audit-xls skill decide my projections look unreasonable?**

Logic and reasonableness checks are part of the model scope (whole-workbook audit) in the audit-xls skill, found in the earnings-reviewer plugin of Anthropic's anthropics/financial-services repository. Claude is told to flag revenue growth above 100% that has no explanation and margins outside industry norms. Terminal value above about 75% of DCF (discounted cash flow) enterprise value counts as a yellow flag. Hockey-stick projections, which ramp unrealistically in the out-years, get flagged, as does EBITDA that compounds to an absurd dollar amount by Year 10. The last check covers edge cases: the model breaking at 0% or negative growth or at negative EBITDA, or leverage going negative.